**`user_profile_deleted`**

`user_profile_deleted` is the value of the `type` field in a successful (200) response from the Claude API's beta Delete User Profile endpoint, `DELETE /v1/user_profiles/{user_profile_id}`. Two more fields appear beside it, `id` and `user_profile_id`. In the documented example response, both of them hold the same profile ID.

```json
{
  "id": "uprof_011CZkZCu8hGbp5mYRQgUmz9",
  "type": "user_profile_deleted",
  "user_profile_id": "uprof_011CZkZCu8hGbp5mYRQgUmz9"
}
```